**Q: What did 2.1.327 do to `permissions.blockReadsOutsideWorkingDirectories`?**

Claude Code 2.1.327 made that setting stricter for Bash commands in two ways.

The first change concerns permission modes. In bypass mode and in auto mode, the setting now asks about more Bash commands than it did before. In auto mode it also denies some commands.

The second change concerns deny rules. When a Bash command names a path that falls under a Read or Edit deny rule, `permissions.blockReadsOutsideWorkingDirectories` now refuses more of those commands, in cases where it used to ask. Some commands that you could previously approve at a prompt are therefore refused from 2.1.327 onward.